REST API + Webhooks, the server-side HTTP events pattern in the Zoom plugin's guide "Retrieve Meeting Details and Subscribe to Events", comes with a list of recommended uses. These are backend processing of meeting lifecycle events, attendance tracking, post-meeting workflows, recording download automation and standard event-driven architectures. The pattern uses the `zoom-rest-api` and `webhooks` skills of this partner-built Claude plugin.